**Q: We just want one team to try Claude Desktop against Microsoft Foundry before we commit to anything bigger. What's the quickest way to authenticate, and is there a catch?**

Use an API key. For Claude Desktop on 3P (third-party) with Microsoft Foundry, API-key authentication is the simplest way to start and fits a proof of concept or a single team. You place the key in the managed configuration as `inferenceFoundryApiKey`.

The catch is that it gives no per-user identity. Everyone shares the same key, and that key is a long-lived secret distributed in the managed profile. When you move to a broad rollout where each person should sign in as themselves, in-app Entra ID sign-in is the approach to use.